Marta builds release tooling for a logistics company. Her Claude Code plugin mixes commands that check code with commands that push builds out, and she would like the help listing to show which group each one belongs to.

Folders do this. The command-development reference in the plugin-dev plugin (anthropics/claude-plugins-official) states that a subdirectory inside a plugin's `commands/` directory creates a namespace, a grouping named after the subdirectory. `/help` shows it in the label as "(plugin:plugin-name:namespace)".

If Marta puts files in `review/` and `deploy/`, they appear like this:

- `commands/review/security.md` becomes `/security (plugin:plugin-name:review)`
- `commands/review/style.md` becomes `/style (plugin:plugin-name:review)`
- `commands/deploy/staging.md` becomes `/staging (plugin:plugin-name:deploy)`
- `commands/deploy/prod.md` becomes `/prod (plugin:plugin-name:deploy)`

The command name still comes from the file, and the folder name shows up in the label.